"Can we add this editor to the site by Friday?" Marisol's manager asks. Marisol is a front-end developer at a community newspaper, her codebase is written in JavaScript, and the team has not yet decided between the no-cost edition of the editor and the paid one.

The editor is CKEditor 5, and a plugin in the Claude marketplace addresses this job. Its listing reads: "Install, configure, and integrate CKEditor 5 (free and premium) in any JavaScript project." Two details there matter to Marisol. The listing covers both free and premium CKEditor 5, so it applies whichever way the team decides. It also says any JavaScript project, which includes hers. The entry appears on the Plugins page at claude.com/marketplace/plugins, where plugins are presented as a way to bring existing tools into every Claude conversation.